**A member still uses a connector that a Claude Enterprise role blocks**

An admin sets a connector to "Blocked" in a custom role, yet someone with that role keeps using it. Two things are worth checking in Claude Enterprise. One is the member's role, which must be "Custom" for the block to apply. The other is whether a second role grants the connector, because across roles the most permissive setting takes effect. The granting roles are named in the conflict warning on the connector's row.